Suppose pods exchanged tokens with the Claude API through Workload Identity Federation (WIF) without trouble, the cluster was upgraded, and now exchanges fail with a signature error. If the upgrade rotated the service account signing key, an uncommon event mostly tied to upgrades, the federation issuer may still hold the old keys. Failures continue until the developer runs `kubectl get --raw /openid/v1/jwks` inside the cluster and pushes the new key set (JWKS) to the issuer. This upkeep falls on the developer for issuers registered with `"type": "inline"`.